An analytics developer builds a dashboard of how many files colleagues take out of Claude. A tester downloads five charts at once from a chat, and the dashboard rises by only one. A later download by file ID doesn't register at all.

Both results match how the Compliance API defines `claude_file_exported` in its feed, `GET /v1/compliance/activities`. The type covers a file exported from Claude to an external storage destination. It also covers a person using a Claude app to download a file from the sandbox of a chat, whether their own or one shared with them. Downloading several files at once is one activity, so counting activities doesn't count files. A file downloaded by its file ID is recorded as `claude_file_viewed` instead.

```http
GET /v1/compliance/activities?activity_types[]=claude_file_exported&activity_types[]=claude_file_viewed
```

The `claude_file_viewed` type also covers a user viewing a file in Claude.ai.